**Plain text document citations**

Plain text document citations in the Claude API work on raw text. A request can include one document or several, and the text is chunked into sentences automatically. Claude then cites those sentences where appropriate. A single citation can cover multiple sentences together, but Claude will not cite any text smaller than a sentence. This describes the citations feature, which is supported on all current Claude models, including `claude-sonnet-5-5`. Citations from plain text documents use the char location format.